**Q: Prerequisites for the claude-quickstarts self-hosted Docker sandbox demo?**

You need three tools and a way to authenticate. The demo, which runs managed-agent sessions in per-session containers on your own hardware, requires Docker, `jq` and the `ant` CLI at version 2.0 or later. The CLI installs with Homebrew:

```sh
brew install anthropics/tap/ant
```

For authentication, either run `ant auth login` once or export `ANTHROPIC_API_KEY` in your shell. One of the two is enough. The `jq` tool is what the demo's commands use to read the agent and environment IDs out of `claude-lock.json`, the lockfile that `ant apply` writes during setup. The demo lives in `managed-agents/self-hosted-sandboxes/docker` in the repository.